**Q: I administer a couple of Claude Console organizations. How do I make sure my script is pointed at the right one before it changes anything?**

Call `client.beta.organization.retrieve()` first and look at the name. In the Anthropic Python SDK (`anthropic>=1.1.0`), this Admin API method calls `GET /v1/organizations/me` and returns the organization's name and id:

```python
import anthropic

client = anthropic.Anthropic(profile="admin")
org = client.beta.organization.retrieve()
print(f"Connected to {org.name} ({org.id})")
```

Here `admin` is an OAuth profile created with `ant auth login --profile admin --scope org:admin`. The check matters because an admin credential is bound to one organization. Each later call, such as creating an invite or a workspace, reads or writes that organization.